**Questions and answers on TRES Finance ledger links**

These answers follow tres-ledger-link, the skill in the TRES Finance plugin for Claude Code that builds filtered URLs for the ledger's Transactions tab.

*What kind of request is the skill for?*
It handles general, ad-hoc views described in everyday English. When a user asks for a ledger, dashboard or filter link, the skill tells Claude to use it and never to hand-craft the URL elsewhere.

*How can a transaction that was just created be made visible right away?*
Put its hash in `transactionHash` and add `dateType=All%20time`. A pending or backdated row then shows immediately.

*How are transactions filtered by notes?*
With `commentContains`. Use `1` for transactions that have notes, `-1` for those with none, or any text string to search what the notes say. The show-all value, `0`, is omitted from the URL.

*Can an amount filter have only a lower bound?*
Yes, provided `amountBetween` keeps its single comma. USD-only transfers of 50k or more use:

```
?assetClasses=FIAT&amountBetween=50000,&amountAsset=USD
```

*What does a quarterly view of failed transactions missing fiat look like?*
For Q1 2026, the skill's example joins a custom date range to two booleans:

```
?fromDate=2026-01-01&toDate=2026-03-31&dateType=Custom%20date&failedTransactions=true&missingFiat=true
```

*How are specific wallets shown across all time?*
The example carries no dates and comma-joins the wallet IDs in `internalAccounts`:

```
?dateType=All%20time&internalAccounts=12345,67890
```